Two weeks of work sit in the estimate a developer wrote for a city zoo on Claude Enterprise: a database, a nightly import, and some charts. The request behind it was modest. The operations director wants to look at how staff are taking to Claude now and then.

Viewing alone requires no build. The Analytics dashboard in claude.ai, at https://claude.ai/analytics/activity, displays engagement and adoption data inside the product, so the developer can point the director there.

The programmatic route is the Claude Enterprise Analytics API, which suits the zoo if it later wants the data in its own systems. That route takes more setup: the primary owner turns on the **Analytics API** toggle in claude.ai's API settings and creates an Analytics API key with the `read:analytics` scope, and the developer's code calls endpoints under `https://api.anthropic.com/v1/organizations/analytics/`.